To print Claude's final output in a TypeScript terminal program that answers clarifying questions, the Claude Agent SDK example tests each message with `if ("result" in message) console.log(message.result);` inside `for await (const message of query(...))`. The user's typed replies come through `readline/promises`. Both `query` and the `PermissionResult` type, which the question handler returns, are imported from `@anthropic-ai/claude-agent-sdk`.

```typescript
import { query } from "@anthropic-ai/claude-agent-sdk";
import type { PermissionResult } from "@anthropic-ai/claude-agent-sdk";
import * as readline from "readline/promises";

async function prompt(question: string): Promise<string> {
  const rl = readline.createInterface({ input: process.stdin, output: process.stdout });
  const answer = await rl.question(question);
  rl.close();
  return answer;
}
```